SEP-1686, titled "Tasks", is a proposal for the Model Context Protocol (MCP). Its type is Standards Track, it was created on 2025-10-20, and its authors are Surbhi Bansal and Luca Chang. The sponsor field lists none. The proposal has reached Final status, which means that it stands as a historical record of the design as accepted, and its pull request is #1686 in the `modelcontextprotocol/modelcontextprotocol` repository.